List Slack Workspaces, part of the Claude Tag API, can omit workspaces in an organization that connected a Slack Enterprise Grid. Grid workspaces that aren't set up don't appear in the results. An audit of Claude Tag settings must check claude.ai for them, since iterating over the listed workspaces never reaches them. The Claude Tag API is a beta feature available only to Claude Enterprise organizations.